How does someone reach their Anthropic organization when Claude is used through Claude Models on Google Cloud (Anthropic managed)? Signing in with an email address isn't possible for this organization. The path starts on Google's side: go to the Google Cloud console, bring up the Claude page, and use the button labeled **Open Claude Console**. Google Cloud IAM controls whether that person is let in.